Modern Minimalist is a theme in the theme-factory skill, which is part of Anthropic's anthropics/skills repository on GitHub. Its definition lives in the file `skills/theme-factory/themes/modern-minimalist.md`, which describes it as "A clean and contemporary theme with a sophisticated grayscale palette for maximum versatility." In that repository, a skill is a folder of instructions, scripts and resources that Claude loads dynamically to improve performance on specialized tasks.